**Q: For WACC weights, the dcf-model skill uses total debt over total debt plus market cap, correct?**

No, it uses net debt, and it divides by enterprise value (EV). The dcf-model skill in Anthropic's financial-services repository gives Claude these formulas for the weighted average cost of capital:

```
Equity Weight = Market Cap / EV
Debt Weight = Net Debt / EV
WACC = (Cost of Equity × Equity Weight) + (After-tax Cost of Debt × Debt Weight)
```

The skill defines net debt as total debt minus cash, and EV as market cap plus net debt, so cash is subtracted before the debt weight is computed. The debt term uses the after-tax cost of debt, not the pre-tax figure. On the WACC sheet, equity and debt each get a row showing weight, cost and contribution.